A museum's exhibit-planning assistant supports curators through weeks of discussion about loans, wall text and floor layouts. Its developer deletes the oldest turns by hand when the history grows, and curators notice forgotten decisions.

Threshold compaction, a beta feature of the Claude Messages API, replaces older context with a summary automatically. All of its configuration lives in one edit object inside `context_management.edits`, sent with the beta header `compact-2026-01-12`. In the Python SDK:

```python
context_management={"edits": [{
    "type": "compact_20260112",
    "trigger": {"type": "input_tokens", "value": 150000},
    "instructions": "Keep object lists and layout decisions.",
    "pause_after_compaction": False,
}]}
```

Only the string `type` is required, and it must be `"compact_20260112"`. The `trigger` object sets when summarizing starts. The `instructions` string supplies a custom summarization prompt, which replaces the default one. The boolean `pause_after_compaction` decides whether the API stops once the summary is generated.